Rafael wants to move a Windows device from standard Claude Desktop to the offline package, and both carry the same `Version`. He ran Anthropic's `Install-Claude.ps1`, which printed "Nothing to do." and exited with code 0, yet the standard package was still there. That is what the script does when the same-version package is provisioned: it leaves the standard package in place.

Running `Add-AppxProvisionedPackage` by itself is worse. With one installed package of the same `Version`, it fails with error `0x80073CFB` ("The provided package is already installed") and also removes the standard package's provisioning. This case requires the separate procedure for replacing a package when the versions match, which Rafael should follow instead of either shortcut.